Someone who wants to look up an AI/ML paper from Claude, trace its lineage, or check a benchmark leaderboard can do so with a plugin from the Claude marketplace. That plugin also finds related work and lets its users browse conferences, organizations, methods and tasks. All of this is done through the public Papers with Code catalog. The plugin is named Papers with Code, and its listing is at claude.com/marketplace/plugins/papers-with-code.